A research assistant for historians answers questions about long archive documents and points to the passages behind each claim. Its developer wants repeat questions to be cheaper and tries attaching the reuse marker to the individual references nested inside the answers.

Those references are citations, and prompt caching on the Claude API can't cache sub-content blocks such as citations directly. The top-level block is the unit to cache. For citations, that means the top-level document content blocks that serve as source material, so she should put `cache_control` on the archive documents that the citations reference. This is how caching and citations work together effectively. One more exception affects her request builder, which sometimes emits a blank text block as a separator: empty text blocks cannot be cached, so such a block is the wrong place for a breakpoint.